# Troubleshooting: a scheduled Claude Code run can't fetch a JSON schema or an MCP host

**Applies to:** Claude Code cloud sessions on Pro, Max, Ultra, and Team plans, and Enterprise users with a seat that includes Claude Code.

**Symptom.** A cloud scheduled task validates config files against a schema from json.schemastore.org, or reads from a Model Context Protocol (MCP) host under modelcontextprotocol.io, and the request doesn't get through.

**Start with the environment.** A cloud environment is the configuration a cloud session runs in: network access, environment variables, network secrets, and a setup script. Cloud scheduled tasks use the same environments and the same network access levels as other cloud sessions, so diagnose the run the way you would any session in that environment.

**Check the network setting.** The default allowed domains are reachable when the environment uses **Limited** network access with the **Allow package managers** checkbox checked. A new environment starts with that box checked, so confirm that nobody has cleared it or changed the access level.

**Compare the hostname with the list.** Two categories of default allowed domains matter here:

| Category | Entries |
|---|---|
| Schema and configuration | json-schema.org, www.json-schema.org, json.schemastore.org, www.schemastore.org |
| Model Context Protocol | `*.modelcontextprotocol.io` |

The four schema entries are specific hostnames, while the MCP entry is a wildcard. A schema served from some other host isn't covered by the "Schema and configuration" category.

**Rule out the HIPAA exception.** If your organization has the unified HIPAA configuration applied, don't rely on this table. The domains that sessions can reach under that configuration are listed separately, under "Network access with the unified HIPAA configuration."